**Worked Comparison: One Large Prompt or Two Smaller Ones on Claude Haiku 5.5**

A retailer extracts product attributes from supplier catalogs. Extraction at high volume is the kind of work Claude Haiku 5.5 is built for, along with classification, routing and sub-agent tasks. It is the current Haiku, fast and low in cost, and it succeeds Claude Haiku 4.5.

One catalog measures 160K tokens on Claude Haiku 5.5. It fits easily, since the model has a 1M context window and returns up to 128K output tokens. The price, however, depends on prompt size. Figures are per MTok (million tokens), input first:

| Prompt size | Input | Output |
|---|---|---|
| 100K tokens or fewer | $0.10 | $0.50 |
| More than 100K tokens | $0.50 | $2.50 |

Sent whole, the catalog falls in the upper tier. Divided into two prompts of 80K tokens, each half stays in the lower tier, where both rates are one fifth as high. Splitting suits this job because each product entry can be read independently. A task that needs the whole catalog in view has a reason to pay the upper rate.

The measurement must come from the right model. Claude Haiku 5.5 has a newer tokenizer that counts identical text as roughly 30% more tokens. A chunk recorded as 80K tokens under an older count becomes about 104K, which crosses the 100K line.

Staying on Claude Haiku 4.5 remains possible, as it is still served. Its limits are tighter: 200K tokens of context and 64K of output. It also thinks only through manual extended thinking with `budget_tokens` and offers no `effort` parameter.